**Q: What keeps a mod that one of my developers installs in Claude Code from overriding our permission deny rules? And can we load our own mods first?**

A built-in mod called `sec-default` ("security default") handles this. Mods are TypeScript functions that change how Claude Code works, and on Team and Enterprise plans, and on any machine with managed settings, `sec-default` loads first. It stops user-installed mods from doing risky things, with overriding your permission deny rules as one example. Its source code can be viewed if you want to see what it restricts. Admins can load their own mods first instead, but there is a condition: to keep the restrictions of `sec-default`, you have to add it to your list.